A permission policy of `{"type": "always_ask"}` and the setting `enabled: true` make up the default tool configuration in the example Managed Agents thread on Amazon Bedrock (beta, Claude API). Both values sit in `default_config`, beside a `configs` array, on a toolset whose type is `agent_toolset_20260401`. The example response of Get Session Thread (Amazon Bedrock) lists this toolset in the `agent.tools` array.